**We keep an index of team resources and it's stale a week after anyone touches it. Do I have to re-ask Claude Tag every time I want a fresh version?**

No. Claude Tag can keep an output current by updating it in place over time, without anyone asking again. An index is one of the good fits for this, along with a digest or a standing report.

The kept-current output can take any of the forms Claude posts, such as a message in the thread, an attached file or chart, or an interactive page. Because the update happens in place, your team looks at the same item each time and finds the current version there.